A consultant sets up Claude Desktop on 3P with Google Cloud's Agent Platform (formerly Vertex AI) for several clients. One hands her a key file, one uses Google Workspace accounts, one uses Okta, and one has its own tool that prints a bearer token. The choices in the configuration window are not named the way her clients describe them.

The setting is **Credential kind**, in the **Vertex AI credentials** card under **Developer > Configure Third-Party Inference…**. Each value matches one authentication approach:

| Authentication approach | Credential kind |
| - | - |
| Service-account key | **Cloud vendor profile** |
| In-app Google sign-in | **Interactive sign-in** |
| In-app Workforce Identity sign-in | **Workforce Identity** |
| Credential helper | **Helper script** |

The key-file client gets **Cloud vendor profile**, the Workspace client **Interactive sign-in**, the Okta client **Workforce Identity**, and the client with a token tool **Helper script**.